`ant '@completion' <shell>` is how shell completion is obtained for `ant`, Anthropic's CLI for the Claude API. The shell argument is one of four values: `zsh`, `bash`, `fish` or `pwsh`. The single quotes belong to the command and should be kept, because PowerShell takes an unquoted `@completion` for a variable and drops it.

```sh
ant '@completion' fish
```